AirOps, the company behind the AirOps AI Marketing Platform in the Claude Marketplace, says that it helps marketing leaders win AI search. It names three routes to that outcome: strategy, content systems, and multichannel execution. The claim is AirOps' own description of its work, and the platform it accompanies is listed as powered by Claude.